**Q: Is there a worked example where Claude has more than one tool and I can watch it reason about which to use? I learn better from running code.**

Yes. The Claude Cookbook notebook "Extended thinking with tool use" has a multiple-tool-calls example in Python. It gives Claude Sonnet 5.5 (`claude-sonnet-5-5`) two mock tools, `weather` and `news`, in a single `tools` list. Both are mocks that return hardcoded data.

The prompt describes an outdoor tech meetup in London and asks Claude to work out which tools it needs and in what order, use them, and then recommend whether to move indoors and what to open the talk with. The notebook prints the thinking blocks, which hold Claude's reasoning, so you can see how it makes those choices.